**Version and license of the vendored httpx-aiohttp**

The httpx-aiohttp code vendored (copied into the source tree) in the Anthropic SDK for Python is version 0.2.0 of the library hosted at github.com/karpetrosyan/httpx-aiohttp. Its copyright line reads © 2025, Karen Petrosyan. The license is BSD-3-Clause, and the full text is kept in the `LICENSE` file of the vendored directory, `src/anthropic/_vendor/httpx_aiohttp/`.